API keys, passwords, and other credentials must stay out of a custom skill for Claude. The rule covers the skill's scripts and every other part of the skill, including `SKILL.md`, because everyone the skill is shared with receives its files. When a script needs to reach an outside service, the skill should have Claude use a connector for that service. With a connector, each person signs in with their own account.